**Q: I assumed an AI lead tool would hand me hundreds of prospects. Isn't that what the lead-finder skill in Anthropic's Small Business plugin aims for?**

No, the target is 40 to 60 companies, and the small number is deliberate. The skill's sourcing guide argues that a five-hundred-row scrape "looks impressive and gets ignored." The owner cannot tell which twenty to start with, and finding out takes more effort than the original manual process did. By contrast, the guide says that forty researched rows, each with a reason attached, get worked. Claude is aiming for a list that an owner will act on, so every row is meant to come with its reason for being there.